**Finding the Claude Code version behind a Claude Desktop session**

A value like `2.1.286` identifies the Claude Code version that a session in the Claude Desktop app runs. To find that value, open the **Code** tab, where each conversation is a session, and use a local session, meaning one that runs on your own machine. The version appears in the **Claude Code** row of the output you get after entering `/status`.